Common ways that a small business's social posting can go wrong, such as drafting captions before reading the owner's voice profile or generating Canva designs without a budget plan, are written down for Claude as a list of failure modes. Each one carries a "Why it matters" explanation plus a bad and a good example. That list is `reference/gotchas.md`, the gotchas file of the social-content-engine skill, which ships in Anthropic's small-business plugin in the anthropics/knowledge-work-plugins repository on GitHub.